Reaching Settings comes before anything else when subscribing to the Pro plan in the Android app, because the upgrade cards are located there. The way in is to launch the app, bring up the side menu, and tap the gear, initials or photo at the bottom. These are the opening steps of signing up for Claude Pro on Claude for Android.